The Glean `/rest/api/v1/feedback` endpoint answers a successful call in one of two ways: real Glean returns `200` with an empty body, and Glean-compatible backends return `{"status": "ok", "recorded": N}`. In both cases a 2xx status means the feedback was recorded. The example in Anthropic's enterprise-search skill (claude-tag-plugins repository) discards the body and prints only the status code:

```bash
curl -sS "${GLEAN_BASE_URL}/rest/api/v1/feedback" \
  -H "Authorization: Bearer ${GLEAN_API_TOKEN}" \
  -H "Content-Type: application/json" \
  -d '{"event": "UPVOTE", "trackingTokens": ["token-from-search-result"]}' \
  -w '%{http_code}\n' -o /dev/null
```